A customer who usually pays on time and one who is late on most invoices get differently worded reminders when a bill goes overdue. The first receives a friendly note that assumes an oversight, and the second receives a direct message with a deadline. Fitting the email's tone to payment history in this way is the job of the invoice-chase skill in Anthropic's Small Business plugin (repository anthropics/knowledge-work-plugins). Its rules for scoring customers and choosing a tone are written in the skill's `tone-matching.md` reference file.